**What is an "offline reviewer," and is there starter code?**

*Someone on my team suggested an offline reviewer for our Claude Managed Agents deployment. Is that a setting on the session? I'd like an example to begin from.*

It is an optional job that you run, apart from the sessions under review. For Claude Managed Agents (beta), the reviewer reads each session's events after they are written and flags behavior beyond what you granted the agent. Claude does the reading, since a long session has more events than a person can work through.

For a starting point, use the security review recipe in the Claude Cookbook, `managed-agents-cma-agent-security-review`. It includes a review prompt, setup steps, and working code:

```
https://platform.claude.com/cookbook/managed-agents-cma-agent-security-review
```